**Q: I'm new to product counsel work. Does the marketing-claims-review skill in Anthropic's claude-for-legal repo treat some kinds of marketing copy as needing extra disclosure checks?**

Yes. The skill belongs to the product-legal plugin in the claude-for-legal GitHub repository, and it names four "disclosure overlays." An overlay is a fact pattern that places marketing copy inside an additional disclosure regime. The four are:

1. Testimonials or reviews
2. Influencer content
3. "Results may vary" or atypical results
4. Free trial, auto-renewal or negative option offers

When the copy involves any of them, the skill directs Claude to research the disclosure requirements currently in force in the applicable jurisdictions and to check that they are up to date.